AI Fluency for Scientists (beta), offered on Claude Academy, points out that new models come out often and that their public scores say little about your own work. The course therefore has learners set up a personal benchmark, a repeatable way to measure whether AI is improving at the tasks they care about. With it, they can tell in minutes whether a new model is better at their work.